A financial-modeling assistant works through a spreadsheet over many turns, and later steps build on reasoning from earlier ones. The same company runs a quick product Q&A chat where old reasoning merely takes up room. The developer wants a different policy for each.

Thinking block clearing provides that control. It is the `clear_thinking_20251015` strategy of context editing, a beta Claude API feature enabled with the header `context-management-2025-06-27`. The strategy manages `thinking` blocks from earlier assistant turns, and its `keep` parameter governs how much is preserved.

For the modeling assistant, the developer keeps more thinking blocks to maintain reasoning continuity. For the Q&A chat, clearing them more aggressively saves context space. Prompt caching is part of the trade-off: kept thinking blocks preserve the prompt cache, while clearing invalidates the cache at the point where the clearing occurs.